**Can Claude Tag look at a GitHub repo without being able to change anything in it? When did that show up?**

Yes. Anthropic announced read-only GitHub access for Claude Tag in its changelog on December 7, 2026. Claude Tag lets people in Slack put questions to Claude, and with this option an admin on a Team or Enterprise plan can open a GitHub repository to those questions while keeping Claude from modifying it. The changelog entry is titled "Claude Tag now supports read-only GitHub access." The choice is made for a given repository, and it is an admin who makes it.